Environment variable credentials are a kind of credential that Claude Managed Agents vaults have supported since June 9, 2026. They securely inject secrets into the agent's sandbox. They are intended for CLIs, SDKs, and other services that authenticate through environment variables, so an agent can use those tools with a secret held in a vault.